A research director at an asset manager has been asked to brief colleagues on a sector her team has never covered. She wants the background, the main players, comparable valuations and a few names worth a closer look, all in one document.

The `market-researcher` managed-agent template in Anthropic's GitHub repository anthropics/financial-services is built for this job. It lives in `managed-agent-cookbooks/market-researcher`. It starts from a sector or theme and moves through five stages in order: an industry overview, a competitive landscape, peer comps (a comparison of similar companies), an ideas shortlist and, last, a research note.

A run is started with a steering event, the message that tells the deployed agent what to work on. For this template it has the form below, so she fills in her sector and the angle she cares about.

```
Primer: <sector or theme>, angle: <text>
```